Support engineer Greta hears that Claude Code replies sometimes stop partway. She needs to separate broken connections from responses that Claude Code itself stopped reading, and her current method is asking users what they remember.

On Claude Code v2.1.349 or later, the OpenTelemetry `claude_code.api_request` event has a `request_status` attribute for this. It reads `"cancelled"` when Claude Code stopped reading the response and `"failed"` when the response stream broke. In every other case the attribute is absent, so Greta shouldn't look for a success value; she filters on the two strings and counts each.

When either value is present, `output_tokens` can be an estimate. If Greta also reports token totals, she should flag those rows as approximate.